Lena administers a teaching lab where students start Claude Code in several ways: a shell alias, a Makefile target and plain typing. She wants every launch to behave as if the `--restricted` flag had been passed, and she has been editing each launcher to append it, missing one now and then.

An environment variable covers all of them at once. Setting `CLAUDE_CODE_RESTRICTED` to `1` starts the Claude Code session in restricted mode, exactly as passing `--restricted` does.

```bash
export CLAUDE_CODE_RESTRICTED=1
claude
```

On macOS, Linux or WSL, adding the `export` line to `~/.bashrc` or `~/.zshrc` applies it to every session. Lena should not place it in the `env` block of a `settings.json` file, since Claude Code ignores this variable there. The lab machines need Claude Code v2.1.248 or later.